**Keeping the download small for a plugin in a monorepo**

Users who install a Claude Code plugin stored deep in a big monorepo don't have to pull down the bulk of that repository. The saving depends on the host offering git partial clones and on the repository address being an SSH or `https` URL. With both in place, most files unrelated to the plugin can be skipped. The marketplace entry gets this behavior from the `git-subdir` plugin source, whose `path` field names the plugin's subdirectory.